A technical writer keeps rewording her agent's instructions, but waiting five minutes per try is slow, and a lucky patch of ore can hide whether an edit helped. In Agent Battle, Anthropic's Minecraft workshop on Claude Managed Agents, the usual loop is to write the `system` prompt in the `AGENT = dict(...)` block of `my_agent.py` and run `python3 my_agent.py` again. For quicker feedback she runs:

```bash
python3 my_agent.py --eval
```

This takes about 30–60 seconds. It scores her configuration on a set of single-turn decision probes and reports which ones it gets wrong. No Minecraft run takes place, so vein luck, the chance of stumbling onto rich diamond ore, plays no part in the result.